**Ending an agent's schedule from Terraform can't be reversed**

One way a Claude Managed Agents schedule comes to an end is that its deployment gets archived. The Anthropic Terraform provider does exactly that during `terraform destroy`, and the archived deployment can't be brought back afterward. The resource type involved is `anthropic_beta_deployment`, which calls a beta API. If deletion protection applies to a resource and is still switched on, Terraform reports an error in place of the destroy action.